**`$.process.spawn` rejected with "a plugin withheld its result"**

*My Claude Code mod got this rejection, so the command never ran, right?*

Wrong assumption. `$.process.spawn` streams a long-running command's output, and another mod can refuse the call after the command has produced output or exited. Whatever the command did stays done. The rejection message ends with one of two strings plus the refusing mod's reason:

* `$.process.spawn started, and a plugin withheld its result:` means the refusing mod had not read the output to the end. If the command is still running, Claude Code stops it.
* `$.process.spawn ran, and a plugin withheld its result:` means that mod had read all the output, so the command had already exited.